A multi-tenant e-commerce copywriting app keeps the "current customer" in a shared variable. Under load, one shop's job picks up another shop's ID, and the developer assumes that Claude would reject the mismatch.

It wouldn't. With Linked billing (Claude Platform OAuth, beta), a customer-billed request that names a different linked customer's user profile is charged to that customer's organization, and no error signals it. A successful response doesn't say who paid either. The back end has to verify the profile ID on every request, the value passed as `user_profile_id` in the Python SDK and sent in the `anthropic-user-profile-id` header.

Reproducing the bug has a cost as well. A test customer, meaning a second Claude organization of your own, pays real money for billed requests, just like any other customer.